A developer of a recipe website plans to have an agent check for broken links every night. She assumes that the record of each night's work vanishes when the run finishes, and she wants to know what actually remains afterward.

With scheduled deployments in Claude Managed Agents (beta), each nightly run starts a session, and sessions are stateful resources. A session's transcript persists until she deletes it. If she prefers not to keep old link-check transcripts, deleting them is a step she has to take herself.

Scheduled deployments are also not eligible for zero data retention (ZDR). There is one exception: self-hosted Managed Agents under Legacy ZDR. A deployment outside that exception, such as a link checker running in a cloud environment, should be planned as not ZDR-eligible, with transcripts that stay stored until they are removed.